**Allow "Always allow" for connector tools**, a Claude Cowork organization setting on Team and Enterprise plans, has two effects while it's off, which is its default state. First, "Allow for all tasks" is grayed out in Cowork's approval dialog, even when organization-wide tool policies permit those write-capable tools. Second, always-allow preferences saved earlier for write tools aren't honored. Members approve these tools per task until the setting is turned on.